**A faster summarizer on a fixed budget**

A developer whose Claude API summarizer feels slow, and whose budget cannot grow, still has room to act. The wait for output shrinks when the model has fewer tokens to write, and that can come from describing the form of the answer in the prompt or from setting effort lower. Neither change adds cost. Each can hurt results, by cutting needed content or by trading away some capability, so both are run through the eval. They target the same latency term as the paid lever, fast mode (the `speed` field), which is evaluated too.